`action={"type": "block"}` turns a Python SDK `domains.create` call into a block entry, a Claude Tag domain entry that refuses requests to a host Claude could otherwise reach. The first argument is the Bundle's `capp_` ID, and switching the type to `allow` creates an allow entry.

```python
client = anthropic.Anthropic()

domain = client.beta.organization.claude_tag.bundles.domains.create(
    "capp_011CZkZjLP1cWxj5EtMmdgbq",
    match={"hosts": ["uploads.example.com"]},
    action={"type": "block"},
)

print(domain.id)
```

Domain entries don't cover some requests, such as pages opened with Claude's fetch tool. The Claude Tag API is in beta for Claude Enterprise organizations only.